A company running the Enterprise Frontier Safeguards (EFS) beta on Claude Models on Google Cloud (Google managed) or on Amazon Bedrock faces a conflict if it has a Business Associate Agreement (BAA) with Anthropic, because EFS currently isn't available on those two platforms with a BAA. The company should consult its Anthropic account team before enabling the setting that depends on a BAA, which is HIPAA readiness.